**Q: Users in Claude Desktop on 3P are seeing a few variations of "your organization's policy" blocking plugin connectors. Do the different wordings mean different things?**

Yes, each wording has its own check. In Claude Desktop on 3P (third-party), the plugin server lists `allowedPluginMcpServers` and `deniedPluginMcpServers` decide which plugin-provided remote MCP servers sessions connect to.

- **"Your organization’s policy may not allow `<server-name>` to run."** Check that those lists allow the server, and that the server's entry in the plugin's `.mcp.json` is valid.
- **"Disabled by your organization"** or **"Your organization’s policy doesn’t allow `<server-name>` to run."** Check whether `allowedPluginMcpServers` is set to an empty list.